`enforceAnthropicSignIn` is a Boolean managed setting in Claude Code v2.1.329 or later, unset by default. It requires either a claude.ai login on Anthropic's API or an Enterprise Admin Console sign-in. The Enterprise Admin Console route satisfies it only if your organization appears in `forceLoginOrgUUID` or `allowedAdminConsoleOrgUUIDs` and `policyHelper` is left unset. The key has a side effect to plan for: it also stops Claude Desktop sessions that run on a cloud provider or gateway.